**Q: I'm curious what help Anthropic's `k12-lesson-differentiation` skill gives a social studies teacher for spotting mistakes mid-lesson. Where does that guidance come from?**

A: Rule R5 of the skill's social studies reference requires per-level misconception notes in the teacher plan. They contain three things: the common disciplinary errors specific to each level, a teacher prompt, and a signal for when to pull a small group. The notes are sourced from the Learning Commons Knowledge Graph, which Claude reaches through a connector included with Claude for Teachers, when that sourcing is available. Otherwise they are drafted.